**Comparing Five Skills of the Atlassian MCP Plugin**

The Atlassian MCP plugin, which connects Claude Code to Atlassian Cloud products, comes with skills: named commands that begin with a slash and each handle one kind of job. Its Claude marketplace listing says that the available skills include the five compared here.

| Skill | Works on | What it does |
|---|---|---|
| /capture-tasks-from-meeting-notes | Meeting notes | Extracts action items and creates assigned Jira tickets |
| /spec-to-backlog | Confluence specs | Converts them into structured Jira backlogs |
| /generate-status-report | A project | Creates and publishes project updates |
| /search-company-knowledge | Internal documentation | Queries it |
| /triage-issue | Issues | Categorizes and prioritizes them |

Two of the five turn written material into Jira work. They differ in what goes in and what comes out: /capture-tasks-from-meeting-notes starts from notes of a meeting and ends with tickets that are assigned, while /spec-to-backlog starts from a spec held in Confluence and ends with a structured backlog.

The remaining three each have a different aim. With /generate-status-report the product is a project update, which the skill both writes and publishes. With /search-company-knowledge the aim is retrieval from the documentation that an organization keeps internally. With /triage-issue the aim is sorting, since the skill gives issues a category and a priority.